Some interactive UI outgrows the space that a Claude conversation offers. For an MCP App (UI rendered in Claude by a developer's MCP server), Claude provides two ways to get more room: the app can sit next to the conversation, which is called the side panel, or it can be shown full screen. One caveat applies to the first option, because not every organization has access to the side panel.